**`agents` and `agent` options**

`agents` and `agent` are two related fields in the `Options` object for the TypeScript Agent SDK's `query()`, and both default to `undefined`. `agents` is a record that maps names to `AgentDefinition` values and defines subagents programmatically. `agent` is a string giving the agent name for the main thread. The agent it names must be defined either in the `agents` option or in settings.